Classifying what blocks a research project comes before choosing how to get around it. An obstacle can be technical, biological, competitive or interpretive in type, and run-of-the-mill, existential or end-stage in severity. Describing and sorting it this way is Phase 1 of four; the researcher then selects a strategy, applies it, and evaluates the alternatives. Anthropic's Bio-Research plugin sets out this workflow in Skill 7, Problem Inversion Strategies, within its scientific-problem-selection skill.